# How to Approve and Pair the Claude App as a Slack Admin

Someone setting up Claude Tag has asked you to approve the Claude app for your Slack workspace. You can do your part without a Claude account, because the remaining setup takes place on their side, in the Claude console.

**1. Read the consent screen.** Slack's install consent screen shows the full, current list of scopes. Expect bot scopes for reading and posting in channels the app is a member of, reactions, files, canvases, user lookup and public-channel search. The set can change between releases, so rely on the screen over any list saved earlier.

**2. Know what your approval leaves out.** Installing gives Claude no access to GitHub, Google Drive, a data warehouse or any other system. An Owner or a Claude Tag admin of the Claude organization provisions those credentials separately, and they live on Anthropic's side, not in Slack.

**3. Request a pairing code.** In a channel, post this with no other text:

```
@Claude connect
```

Alternatively, send this on its own in a direct message with Claude:

```
connect
```

If you use a channel, choose one that belongs only to your workspace, since Claude can decline to reply in guest and shared channels. Slack Connect channels, which are shared with another company, have their own rule: Claude answers there only where an Owner or a Claude Tag admin of the Claude organization has turned it on, and even then its access is limited.

**4. Hand over the code promptly.** Give the returned code to the person who asked you to install the app. It pairs your Slack workspace with their Claude organization and expires after 15 minutes.